One Opus model slowed down quietly and another was scheduled to fail outright. The quiet case was `claude-opus-4-6`: beginning June 29, 2026, its requests for faster output were served at standard speed, billed at standard rates and returned no error. The failing case was `claude-opus-4-7`, given a deprecation on June 25, 2026 and an error after removal on July 24, 2026. Users of either were told to migrate to Claude Opus 4.8. The Claude API feature involved was fast mode, requested with `speed: "fast"`.